# What the Activity Feed can and cannot show about attestation comments

Someone reconstructing the history of a control on the Security posture page in claude.ai will find two gaps in the Activity Feed. Both involve the comment stored with an attestation, which is the value that a member saves on the control.

## Refused saves leave no entry

The page intentionally blocks a save when saving might delete a comment that the member cannot see. It treats a change to another value and a renewal with the same value identically. If the block came from a hidden comment or from a comment that could not be loaded, the attestation is untouched and the feed records nothing. An empty stretch in the feed is therefore no evidence that nobody tried to save.

## Clears leave an incomplete entry

A clear is recorded, but the activity does not reveal whether a comment was deleted with it. Clearing deletes the attestation's comment, even one invisible to the person clearing, and that cannot be reversed. It also ends an attestation that is still in effect, and the page does not always offer a way to attest on that control afterward.

| Event | Recorded? | Comment loss indicated? |
| --- | --- | --- |
| Save refused over a hidden or unloaded comment | No | No entry exists |
| Attestation cleared | Yes | No |

## Hidden comments cannot be copied first

Some organizations have data-handling settings that prevent saving comments. An older comment, saved before those settings applied, remains stored with its attestation while the page hides it. The page, the report downloaded from it, and the Compliance API all withhold it from everyone in the organization, so none of them offers a way to read the text before a clear.